**Decision guide: does a marketing question fit Poptin's Marketing Brain plugin?**

Poptin publishes a plugin called Marketing Brain - SaaS, eCommerce & Sales, which is listed in the Claude marketplace on claude.com and offers marketing expertise for those three fields. Two checks show whether a given question matches what Poptin describes.

**Check 1: is the topic on the list?** The listing names twelve topics to explore. They are sorted here by the kind of question a person might bring; the grouping is for convenience and is not Poptin's.

| If the question is about | Listed topics |
|---|---|
| Being found and understood | SEO (search engine optimization), content strategy, social media, positioning |
| Gaining and contacting prospects | Growth hacks, lead generation, email automation |
| An online store | Ecommerce CRO (conversion rate optimization) |
| Starting and keeping customers | SaaS (software as a service) onboarding, retention |
| Conversations and deals | Live chat, sales proposals |

**Check 2: is the promised output the one that is wanted?** In Poptin's words, a user will "Leave with one priority, what to skip, and a test you can measure." This suits a person who has several options and wants to know which comes first, which to drop and how to check the choice. Someone weighing social media against email automation, for example, is asking about two listed topics, and the question has the shape that Poptin's stated outcome addresses.